**I'm new to Claude Platform. My service needs to call the Claude API in several workspaces. Do I need a separate key for each?**

Not necessarily, because it depends on the key's scope. A Developer API key is scoped either to a single workspace or to the organization.

A workspace-scoped key reaches only the resources inside its own workspace, so with that kind of key you would need one for each workspace your service uses. An organization-scoped key works differently: you pick the workspace by sending a workspace ID header on each Claude API request. Workspace IDs are the identifiers that start with `wrkspc_`.

Choose a workspace-scoped key when a service should stay within one workspace, and an organization-scoped key when it selects the workspace request by request.